A freelance developer looks after chatbots for a dozen small clients, some hosted on Google Cloud and some on AWS. Several still call old Claude models, and she needs to know which combinations of model and cloud remain on offer.

A retired Claude model may still be available on other cloud platforms. The exceptions, by platform, are:

| Platform | Retired models still offered |
| :-- | :-- |
| Claude Models on Google Cloud (Google managed) | Claude Opus 4.1, Claude Opus 4, Claude Sonnet 4 |
| Bedrock | Claude Opus 4.1 |
| Amazon Bedrock (bedrock-runtime) | Claude Sonnet 4.5 |

Only Claude Opus 4.1 appears on both clouds; each of the other three has a single exception. Partner-operated platforms set their own retirement dates, and Anthropic recommends defaulting to the latest models where possible.